**Q: We lost contact with two people in our trial. Doesn't Anthropic's clinical-trial-protocol skill have us mark them withdrawn and enroll two new participants in their place?**

It warns against both moves. The lost-to-follow-up guidance in the clinical-trial-protocol skill, from Anthropic's anthropics/healthcare repository, ends with a "Do Not" list of two items. The first is "Do not consider participant withdrawn without documented contact attempts". The second is "Do not replace LTFU participants (unless protocol specifies)", where LTFU means lost to follow-up. Replacement is therefore possible only when the protocol itself provides for it. The documented attempts that the skill expects number at least 3, use different methods, and are spread over at least 2-4 weeks.